Tearing down a subscription stream is the one situation in which an MCP server sends a cancellation message of its own. In version 2026-07-28 of the Model Context Protocol (MCP), the server is required (MUST) to announce the teardown with a notification whose `requestId` is the ID of the `subscriptions/listen` request behind that stream. The method of that notification is `notifications/cancelled`. Any other server use of the method is forbidden with a MUST NOT, so a server cannot use it to reference other kinds of request.